**Using initial cell type labels in resolVI training**

For initial cell type predictions to inform a spatial model, two settings work together in Anthropic's bio-research plugin. At setup, `labels_key` points to the `predicted_celltype` labels, alongside `layer="counts"`; at model creation, `semisupervised=True` makes the model use them. Training then runs for up to 50 epochs. This is step 2 of the resolVI workflow in the plugin's scvi-tools skill, built on `scvi.external.RESOLVI`.

```python
scvi.external.RESOLVI.setup_anndata(adata, labels_key="predicted_celltype", layer="counts")
model = scvi.external.RESOLVI(adata, semisupervised=True)
model.train(max_epochs=50)
```